Rejected requests are a risk when working Claude API code is redirected to a cheaper model tier without review. Tiers differ in the parameters they accept and in the effort levels they offer, so a developer should verify both for the target before making the move. One parameter deserves explicit attention, since the target may refuse what the code currently sends for it: `thinking`.